The stakeholder-update skill in Anthropic's product-management plugin uses Green, Yellow and Red status colors for on track, at risk and off track, and says they should reflect reality, not optimism. In its words, "Yellow is not a failure — it is good risk communication." The skill also requires asks to be specific and actionable. "We need help" is not an ask, whereas "We need a decision on X by Friday" is one.